A platform engineer at a shipping company is ranking systems by how tightly to lock them down. The log storage cluster sits near the bottom of her list, since it holds records rather than running the business.

Michael Moore, Anthropic's Cybersecurity Lead, would move it up. In his December 2026 article "Seven security projects for defenders to start now," he warns that logs themselves can be compromised or altered. His recommendation is to protect observability infrastructure at least as strongly as the organization's most critical systems.

He adds a second requirement: have backup plans for what happens if that infrastructure is compromised or becomes untrustworthy. For the engineer, this means two changes. The log cluster gets protections no weaker than those on her top-ranked systems, and the team works out in advance what it will do if the logs can no longer be trusted.